**Q: Last time we hired, three of us asked the poor candidate nearly the same questions. Does the hiring skill in Anthropic's small-business plugin have anything to stop that?**

It does. The interview guide recommended by the plugin's job-post-builder skill has a section called the Interview Stage Map. This is a simple table that shows who interviews the candidate at each stage and which competency each stage is assessing.

The skill's reference gives the map two purposes. One is the problem you ran into: it keeps interviewers from asking the same questions. The other is that interviewers can compare notes on different dimensions of the candidate. The reference's sample table has three columns, headed Stage, Interviewer(s) and Competencies Assessed.